A furniture maker named Tobias is adjusting the legs of a stool in Autodesk Fusion while a client sits beside him. He would like each requested change to show up on screen at once, so the client can react before they move on to the next idea.

The Fusion MCP server, which links Claude to a live Autodesk Fusion session, lists real-time interaction with Fusion as one of its key features. Commands are sent to an active Fusion session, and the results appear immediately in the user's design workspace. Because Claude works on the open session itself, Tobias and his client can watch the Fusion window while he types a request to Claude.

For this to work, Fusion has to be installed and running locally, with the MCP server enabled in Fusion and Claude Desktop installed and configured with the correct port.